**I validate every parameter client-side. Can I treat a 400 as impossible?**

*Thinking of making it a fatal assertion in our transcript export.*

Don't, because validation can't rule it out. A 400 from the Claude Compliance API usually means the server rejected a parameter or header, or that the API isn't enabled for the organization. The "transcript page too large" 400 is different: it can occur with entirely valid parameters. The local session messages endpoint returns it for a page of a very large session. Local sessions are those running on users' machines, while remote sessions run in the cloud. Recognize it by `transcript_page_read_limit_exceeded` in `error.details.error_code`, and don't resend the same request.